**Q: I'm building a small launcher script. Is there a link or something similar that can open Claude Code inside VS Code without clicking through the UI?**

There is a URI handler for this. Claude Code 2.1.72, released March 10, 2026, added it for VS Code:

```
vscode://anthropic.claude-code/open
```

Its purpose is to open a new Claude Code tab programmatically, which suits a launcher script. The handler accepts two query parameters, `prompt` and `session`. Both are optional, so the bare URI shown above is a valid starting point, and you can add either parameter when your script needs it. This addition was listed specifically for VS Code.